**Borrowed authority: credentials and text in async tool sessions**

An agent in Claude Managed Agents with async tools (beta, header `managed-agents-2026-04-01`) calls its tools from scripts. A person who confirms calls expects to be the one whose word counts. Two things can take that person's place: a credential that lets a script answer for them, and outside text that the agent or a policy treats as their instruction.

*Credentials.* Whatever credential a script's calls can use, the script can act with. Given a Developer API key or a Claude API access token, a script can confirm its own call, which is why neither should be handed to the agent. Self-hosted workers add another route. A script whose calls can use the worker's AWS or Google Cloud credentials can confirm its own call as well, so tool calls should run where they can't reach those credentials or the cloud metadata server.

*Text in tool results.* Emails, tickets and fetched pages are written by people outside your control. Such text can come back in a tool's result, and a script can pass it along to the agent. An attacker who can shape the text might try to steer the agent with it. This is indirect prompt injection, and it is the reason to treat tool output as untrusted.

*Text in messages.* Outside words can also arrive in a `user.message` event, for example when your application relays a message that someone else wrote. State where relayed text came from. Doing so lowers the risk without removing it, and the `auto` permission policy can still treat the text as your instruction.

The two routes can combine: injected text could supply a motive, and a reachable credential would supply the means to confirm the call.